An illustrator has just finished an autumn collection of 16 posters and set them up as products in Printify. Writing Etsy text for them one after another looks tedious, and he does not want all 16 to carry the same title.

The `write-many-pod-listings` skill, part of the Print on Demand Listings for Etsy plugin in the Claude marketplace, writes Etsy listing text for a group of print on demand products at once. A group can hold up to 20 Printify products, so his 16 posters fit within the limit. Each product gets its own title and its own tags. The skill is meant for when a seller has many print on demand products or a new collection. With this plugin, text is saved back to a product in Printify after the seller approves it.